**Q: Sometimes I just want one quick answer about our Claude usage, not a whole report. Any shortcut for admins?**

Analytics chat is meant for that. It lets Claude Enterprise admins ask about their organization's usage in plain language without pulling a full report. Anthropic's August 2026 cost guide offers two sample questions: "Who are our top spenders this month?" and "Which team's usage grew fastest this quarter?" Analytics chat is one of three features the guide lists for understanding Claude usage. The other two are usage analytics, which break spend down by person, team, and model, and the Analytics API, which sends the same data to other systems.